**Different effort for just one subagent or skill in Claude Code**

*One of my Claude Code subagents needs a different amount of thoroughness than the rest of my work. I thought effort was always session-wide. Am I stuck changing it back and forth?*

You aren't, because effort can be scoped to a single skill or subagent. Set `effort` in the frontmatter of the skill or subagent markdown file:

```yaml
---
effort: high
---
```

That value overrides the effort level, meaning how many resources the model is told to spend, while that skill or subagent runs. Methods such as the `--effort` flag or the `/effort` command work at the session level, whereas the frontmatter field targets one skill or subagent.